A school district's agent copies enrollment data into a state web portal by looking at the screen and clicking. On Claude Fable 5.1 through the Claude API, it declares the `computer_20251124` computer use tool and sends the `computer-use-2025-11-24` beta header. A trial on Claude Fable 5.2 stops at the first request with a 400 `invalid_request_error`.

Claude Fable 5.2 and Claude Mythos 5.2 reject `computer_20251124` on every platform except Amazon Bedrock. They support computer use through the `computer_toolset_20260801` toolset, and that is the form to migrate to.

Claude Fable 5.1 accepts both the earlier tool and the toolset, so the district can work in two steps: move the agent to `computer_toolset_20260801` while still on Claude Fable 5.1, then change the model ID to `claude-fable-5-2`.